Two writes to durable storage should be in place before a C# client for Claude Managed Agents (beta) gains reconnect logic. The function that executes custom tools saves the call's ID ahead of starting the tool, then saves the output ahead of sending it. In-memory state is not enough, because the storage has to outlive the client. A call that turns up in this store is never started again. The client either sends the saved output once more or reports an unknown outcome as an error, using a `BetaManagedAgentsUserCustomToolResultEventParams` with `IsError = true`.